**Q: We added our MCP server to Claude as a custom connector. Where's the setting to mark our own domain as trusted so links from our MCP App open directly?**

A custom connector has no such setting, and neither does a locally configured server. Declaring trusted link destinations is available only to connectors published in the Connectors Directory. For those, an MCP App's `ui/open-link` request (its request for Claude to open a URL) to an allowlisted destination can open immediately, as long as it follows a real user gesture such as a button click. With your custom connector, web links go through the default **Open external link** confirmation modal, which shows the user the destination URL, so build the app to work well with it.